Wei is a hobbyist programmer with a Claude Max subscription. On weekends he wants to try a little program that turns his hiking notes into tidy trail descriptions by calling Claude from code. He has heard that programmatic use is charged apart from the subscription and assumes that his plan contributes nothing toward the experiment.

He is half right. Claude API usage is billed separately from paid Claude plans, but Claude Max, Ultra, and Team plans include monthly credits for the Claude API. As a Max subscriber, Wei is on one of the three plans that carry these credits.

To write the program, he still needs access to the Claude Console, Anthropic's developer platform, which provides API keys and access to Claude models. The Console is a separate product from the paid plan and is set up separately.